Five explanations of routing decisions, rated 5, 4, 4, 3, and 5 by a human reviewer, average 4.2. On an example 1–5 scale, that clears the goal of at least 4 that is suggested for support ticket routing with Claude. The rater is judging how good and how relevant each of Claude's explanations is, and the resulting average is the router's explainability score.